An aquarium's tank-monitoring code exists in Go, C# and Java versions, and one engineer maintains all of them. She wants each version to report a water temperature back to Claude and keeps reaching for the wrong return type.

With the beta tool runner, the SDK helper that runs tools and feeds their results to Claude, the result type depends on the language. C# produces a `BetaToolResultBlockParamContent` wrapped by `Task.FromResult`. Go returns two values, an `anthropic.BetaToolResultBlockParamContentUnion` and an `error`. Java returns a `BetaToolResultBlockParam.Content`.

```csharp
return Task.FromResult<BetaToolResultBlockParamContent>("Tank 3: 24°C");
```

```go
return anthropic.BetaToolResultBlockParamContentUnion{
	OfText: &anthropic.BetaTextBlockParam{Text: "Tank 3: 24°C"},
}, nil
```

```java
input -> BetaToolResultBlockParam.Content.ofString("Tank 3: 24°C")
```

Structured data such as a number or a JSON object should be encoded as a string before it is returned.